# Glossary: terms for Claude API federation on Amazon EKS

These entries cover Workload Identity Federation (WIF), in which an AWS workload exchanges an OIDC identity token for access to the Claude API, as it applies to EKS pods.

**Projected service-account token path.** An alternative to calling AWS STS. Kubernetes natively writes an OIDC-compatible token to disk in the pod, and the Anthropic SDK loads it from a file path. It saves two AWS configuration steps compared with the STS path. It is usable only inside a pod, and it requires `kubectl` access and a cluster with an IAM OIDC provider enabled.

**Cluster OIDC issuer.** The signer of projected tokens, unique to each EKS cluster. Its URL is registered with Anthropic as a federation issuer. This command prints it:

```bash
aws eks describe-cluster \
  --name <cluster-name> \
  --query "cluster.identity.oidc.issuer" \
  --output text
```

The result resembles `https://oidc.eks.us-west-2.amazonaws.com/id/6FA42E7BFDE8549CB...`.

**IRSA token.** IRSA stands for IAM roles for service accounts. The EKS pod identity webhook sees the `eks.amazonaws.com/role-arn` annotation, projects this token automatically and exposes its path as `AWS_WEB_IDENTITY_TOKEN_FILE`. It carries `aud: sts.amazonaws.com` and serves AWS role assumption and AWS API calls, not the Anthropic exchange.

**Anthropic-audience token.** A second token, projected with `audience: https://api.anthropic.com` and mounted at a dedicated path. It is the one exchanged with Anthropic.

**`sub` claim.** The subject of the projected JSON Web Token (JWT), written `system:serviceaccount:<namespace>:<service-account-name>`, for example `system:serviceaccount:inference:inference-worker`.

**`aud` claim.** The audience, `["https://api.anthropic.com"]`, set by the `serviceAccountToken` projection.

**`kubernetes.io` claim.** An object holding the namespace and the service account's `name` and `uid`. The JWT also contains `iss`, `exp`, `iat` and `jti`.